The Sourcegraph plugin for Claude Code, which connects to the user's Sourcegraph instance via MCP for code search and navigation, begins its how-to-use instructions with a setup step. The user sets two environment variables:

```
SOURCEGRAPH_ENDPOINT
SOURCEGRAPH_ACCESS_TOKEN
```

After both are set, the marketplace listing invites the user to try the plugin's commands, such as `/sourcegraph:sg-search`, and its example prompts.